**`starting_at` in a minimal Get Cost Over Time request**

`starting_at` is the inclusive start of the range for `GET /v1/organizations/analytics/cost_report`, the Claude API's legacy Claude Enterprise cost report (`read:analytics` scope required). It takes a timezone-aware RFC 3339 timestamp. With `curl -G`, the `-d` value goes out as a query parameter on the GET request:

```bash
curl -G https://api.anthropic.com/v1/organizations/analytics/cost_report \
    -H 'anthropic-version: 2026-10-21' \
    -H "Authorization: Bearer $ANTHROPIC_API_KEY" \
    -d 'starting_at=2026-09-01T00:00:00Z'
```

No other parameter is set here. `bucket_width` therefore falls back to `1d`, and without `group_by[]` each bucket holds one total. New integrations should use `GET /v1/organizations/analytics/cost`.